**We want progress updates on Claude Mythos 5.2. Where can we actually run that?**

Five platforms list it: the Claude API, Claude Models on Google Cloud (Anthropic managed), Claude Models on Google Cloud (Google managed), Microsoft Foundry (hosted on Anthropic), and Amazon Bedrock (bedrock-runtime). On all five, progress updates, the notes that Claude writes between tool calls, are in beta on the Messages API for the same nine models:

- Claude Fable 5.2, Claude Fable 5.1 and Claude Fable 5
- Claude Mythos 5.2 and Claude Mythos 5.1
- Claude Opus 5.6 and Claude Opus 5.5
- Claude Sonnet 5.6 and Claude Sonnet 5.5

Set `thinking.display` to `"updates"` and send the `thinking-display-updates-2026-08-18` beta. On bedrock-runtime, that beta belongs in the `anthropic_beta` array of the request body.